**Which endpoint gives me all my Managed Agents deployments?**

Send a `GET` request to `/v1/deployments`. This is the List Deployments endpoint of the Claude API, and it belongs to the Managed Agents beta. The result is paginated, so a single call returns one page of deployments along with a cursor for the page that follows. Anthropic's example requests for this endpoint all carry the beta header `anthropic-beta: managed-agents-2026-04-01`:

```bash
curl https://api.anthropic.com/v1/deployments \
    -H 'anthropic-version: 2026-10-21' \
    -H 'anthropic-beta: managed-agents-2026-04-01' \
    -H "Authorization: Bearer $ANTHROPIC_API_KEY"
```

Each item in the returned list describes one Managed Agents deployment.